A research preview MCP tunnel in claude.ai is one whose page shows a **Beta** badge or **Beta token**, or lacks a **Connect tokens** section. The Claude Enterprise instructions for checking a tunnel work for such a tunnel only on release 3.0.0 or later. If the install runs an earlier release, follow the "Upgrading from research preview" procedure or contact your Anthropic account team.